# Worked example: reading `content_block_delta` events

Consider two events from a streamed call to the beta Claude Messages API, made with the `thinking-token-count-2026-05-13` beta set.

```json
{"type": "content_block_delta", "index": 0,
 "delta": {"type": "thinking_delta", "thinking": "Check the units first.", "estimated_tokens": null}}
```

```json
{"type": "content_block_delta", "index": 1, "replayed": true,
 "delta": {"type": "text_delta", "text": "The total is"}}
```

**First event.** The field `estimated_tokens` appears because the beta is set, yet it is `null`, since the thinking text is visible here. A number shows up only when thinking text is withheld, as with `thinking.display` set to `"omitted"`, and a count is due. Each such number estimates thinking tokens produced since the prior count, and their sum over the response serves as a progress indicator.

That sum is unsuitable for billing. Values come as non-negative multiples of a fixed quantum, and the rate at which they arrive is limited, which makes the figure a deliberately lossy hint for display. The authoritative count is still `usage.output_tokens`.

**Second event.** A `text_delta` delivers its content in `text`. The optional `replayed` flag sits on the event, beside `delta`, and `true` means that the response that returned the token had already shown this output.

**Other deltas the same stream could contain.** An `input_json_delta` carries a `partial_json` string, and a `citations_delta` carries a `citation`. A `compaction_delta` has `content` and `encrypted_content`, either of which may be a string or null. A signature delta completes the set of six.